The developer of a recipe assistant on Claude Fable 5.1 adds "use metric units" to each request and deletes the previous copy. That edits earlier turns, so it fails the Claude API's prefix check, which passes thinking blocks only while everything before them is unchanged.

A turn-scoped system message fits: a `role: "system"` entry in `messages` with `clear_at: "next_user_message"`. It is in beta and requires the `mid-conversation-system-clear-at-2026-08-21` header. In Python, after the user message:

```python
messages.append(
    {"role": "system", "content": "Use metric units.", "clear_at": "next_user_message"}
)
```

She appends a fresh copy each turn and leaves old copies in place. The API clears them once a later user message exists.

When she needs to change instructions or tools partway through a session, she sends a mid-conversation system message instead of rewriting `system` or `tools`.